**Q: Will Claude for Government give me any visual warning before our credits run out or expire?**

Yes, on the credit panel of the **Analytics** page, which is in the **Self-managed tiers** view. A **Low balance** badge appears as the balance runs low. Once no credits remain, a **Depleted** badge takes its place.

Expiry gets its own information. When credits expire within 30 days, the panel also shows how much expires next and the last day you can use it. That date is in UTC, unlike the times on the **Overview** tab, which follow your browser's time zone. You see the panel if your organization manages its billing account or is the only organization on it, or if you are a tenant administrator.